After a repository cleanup, Lena's agent definition lives at `custom/review/security.md` inside her Claude Code plugin, `my-plugin`. She pointed the plugin at the file, then went looking for `my-plugin:review:security` and found nothing under that name.

What she met is the naming rule for the `agents` field of the plugin manifest, the `plugin.json` file in `.claude-plugin/`. A file listed in that field loads without subfolder names in its scoped name:

```json
{
  "name": "my-plugin",
  "agents": "./custom/review/security.md"
}
```

This agent loads as `my-plugin:security`, with neither `custom` nor `review` in the name. Folder names become segments only for files that Claude Code finds by scanning subfolders of `agents/`, where `agents/review/security.md` becomes `my-plugin:review:security`. Lena should also know that setting the `agents` key replaces the `agents/` scan rather than adding to it.